**Q: Which delegate callbacks does the Zoom Video SDK Linux command channel example override, and what goes in them?**

A: The Zoom plugin's example shows two overrides for the command channel, the feature that carries custom messages between participants in a session. `onCommandChannelConnectResult(bool isSuccess)` hands the result to `CommandHandler::OnConnectResult`, and only when `isSuccess` is true does it broadcast a first hello message with `SendToAll`. `onCommandReceived` passes each incoming command and its sender to `CommandHandler::OnCommandReceived`. Here `m_cmdHandler` is the delegate's `CommandHandler`, the example's wrapper class for the channel.

```cpp
void onCommandChannelConnectResult(bool isSuccess) override {
    m_cmdHandler->OnConnectResult(isSuccess);
    if (isSuccess) {
        // Channel ready — safe to send commands now
        m_cmdHandler->SendToAll("{\"type\":\"hello\"}");
    }
}

void onCommandReceived(IZoomVideoSDKUser* sender, const zchar_t* strCmd) override {
    m_cmdHandler->OnCommandReceived(sender, strCmd);
}
```